**Every support guide says "log in first," but being locked out of Claude is my whole problem. What now?**

There's a route that works when you can't get into your account. Go to Anthropic's Help Center, click the message icon in the lower right corner, start a conversation, and select the option labeled "I can't login."

Through that path, Anthropic can still help with three kinds of request: deleting your account, exporting your data, and subscription support. If your request concerns a paid subscription, such as a cancellation or a refund eligibility check, be ready for the team to validate details about your account and the payment method you used before it assists.